While setting up a code-review agent on Claude Platform on AWS, a developer hunts for a setting that chooses where stored data lives. He finds none and starts drafting a script to configure it.

The script has nothing to set. The concept he is after is workspace geo, the data residency setting that governs where data is stored at rest and where endpoint processing, such as image transcoding and code execution, occurs. On Claude Platform on AWS, workspace geo is not configurable. Claude Managed Agents sessions on that platform run with a workspace geo of `"us"`, which is currently the only workspace geo available.

Inference geo, meaning where the model itself runs, is an independent setting. For the code-review agent, he can still pin `inference_geo` to `"us"` or `"global"` in the agent's model configuration, using a supported model such as Claude Opus 5.5.